**Keeping a global endpoint while one model needs a specific region**

Some Claude models on Google Cloud's Agent Platform, formerly Vertex AI, may be available only at regional endpoints, and Model Garden is the place to check which. A Claude Code setup with `CLOUD_ML_REGION` set to `global` can keep that value and send just those models to a named region. In PowerShell, for example:

```powershell
$env:VERTEX_REGION_CLAUDE_HAIKU_4_5 = "us-east5"
$env:VERTEX_REGION_CLAUDE_4_6_SONNET = "europe-west1"
```

These belong to the `VERTEX_REGION_CLAUDE_*` family, which has a variable for most model versions.